A novel-drafting tool sends Claude Haiku 4.5 a nearly full manuscript and asks for a long new chapter. The request goes through, yet the chapter breaks off midway with no error.

On Claude 4.5 models and newer, the Claude API accepts a request even when input tokens plus `max_tokens` exceeds the context window size. The window holds both the input and the output being generated, so a large manuscript leaves less room for the reply. If generation reaches the limit, it ends with:

```
stop_reason: "model_context_window_exceeded"
```

The tool should check `stop_reason` for this value to recognize a chapter cut short by the window. Acceptance has a boundary: when the input alone is larger than the context window, every model returns a 400 `invalid_request_error` ("prompt is too long").